**Which HTTP method updates a Claude Tag bundle domain?**

*I'm mocking network calls in my tests and assumed that updating a domain on a Claude Tag bundle would be a PATCH or a PUT. My mock never fires. What does the Anthropic TypeScript SDK send?*

It sends a POST. The beta method `client.beta.organization.claudeTag.bundles.domains.update` calls POST /v1/organizations/claude_tag/bundles/{bundle_id}/domains/{domain_id}, so your mock should match that verb and path. With `client` as the SDK client, `domainID` as the domain to change and `params` as the request parameters, the call is:

```ts
const updated = await client.beta.organization.claudeTag.bundles.domains.update(
  domainID,
  { ...params },
);
```

The return type is `BetaClaudeTagBundleDomain`. Creating a domain is also a POST, but its path stops at /domains, while an update's path ends with {domain_id}.